A platform developer, Noor, is defining response types for an in-house client. She assumed that the call which swaps a repository's token could only ever return a repository object, and a reviewer has asked her to check.

The Claude API's Update Session Resource endpoint (Managed Agents beta, `POST /v1/sessions/{session_id}/resources/{resource_id}`) has three return types:

- `BetaManagedAgentsGitHubRepositoryResource`
- `BetaManagedAgentsFileResource`
- `BetaManagedAgentsMemoryStoreResource`

A type definition that mirrors the endpoint should therefore be a union of all three. The wider return type doesn't widen what the endpoint can do today, though. Its single body parameter is `authorization_token`, and currently only `github_repository` resources support token rotation. The example response for that case carries `"type": "github_repository"`, so Noor should not read the file and memory store types as a sign that their tokens can be rotated.